Tom runs a food truck, and his nephew is adding money tracking to Tom's email agent. The nephew's display code crashes on first launch because the expense list doesn't exist yet, so he has scattered empty defaults through several files.

The UI State and Components Specification in the email-agent demo (anthropics/claude-agent-sdk-demos) puts the starting values in one place, a TypeScript UI state file. The file imports `UIStateTemplate` from `'../types'`, defines an interface for the state (here `FinancialDashboardState`, with `expenses`, `income`, `categories` and `monthlyTotals`), and exports a `config` with `id`, `name`, `description` and `initialState`, the state used when it is created.

```typescript
import { UIStateTemplate } from '../types';

export const config: UIStateTemplate<FinancialDashboardState> = {
  id: "financial_dashboard",
  name: "Financial Dashboard",
  description: "Tracks income, expenses, and financial metrics",
  initialState: {
    expenses: [],
    income: [],
    categories: {},
    monthlyTotals: {}
  }
};
```